Some sign-in problems in the setup of Claude Models on Google Cloud (Anthropic managed) you can solve alone, and one needs an administrator. Clicking **Log out and continue** and switching to the contact address given for the Anthropic organization resolves "Signed in as a different account", which can follow the setup link. Asking a Google Workspace or Cloud Identity administrator to allow the Claude Console in Google Workspace is the response to "Access blocked" on a Google page.